The pager at a water utility keeps firing a "no workers alive" alert for its meter-anomaly agent, although jobs are being picked up. The utility's developer wrote the polling client by hand, with plain HTTP requests.

The alert reads `workers_polling` from the work queue stats of Claude Managed Agents (beta), returned by `GET /v1/environments/{environment_id}/work/stats`. The field counts workers that polled in the last 30 seconds, but only those that send the `Anthropic-Worker-ID` header when polling for work. A custom worker that leaves the header out is invisible to the count, which stays at 0.

Add `Anthropic-Worker-ID` to each poll request, then read the stats again. Run the check from outside the worker host with the organization API key:

```bash
ant beta:environments:work stats
```